**Q: Need a full copy-paste request body: Claude Messages API, one remote MCP server, just two of its tools visible.**

Here is one in the current format of the MCP connector, which is in beta and needs a beta header such as `mcp-client-2025-11-20`. Fill in `messages` and your token:

```json
{
  "model": "claude-opus-5-6",
  "max_tokens": 1000,
  "messages": [
    // ...
  ],
  "mcp_servers": [
    {
      "type": "url",
      "url": "https://mcp.example.com/sse",
      "name": "example-mcp",
      "authorization_token": "YOUR_TOKEN"
    }
  ],
  "tools": [
    {
      "type": "mcp_toolset",
      "mcp_server_name": "example-mcp",
      "default_config": {"enabled": false},
      "configs": {
        "tool1": {"enabled": true},
        "tool2": {"enabled": true}
      }
    }
  ]
}
```

The `mcp_servers` entry says how to reach the Model Context Protocol server. The `mcp_toolset` entry in `tools` decides what gets exposed: `default_config` turns the server's tools off, and `configs` switches `tool1` and `tool2` back on. Replace those two keys with your own tool names.